**Q: Listing a file that doesn't exist in Claude Code's `sandbox.filesystem.denyWrite` is harmless, right? There's nothing there to protect.**

Not on Linux or WSL2. There, when a path on the write-deny list doesn't exist, the sandbox stands in for it with an unreadable placeholder, and tools that look for the file can break. The README for the HIPAA settings example in anthropics/claude-code gives a case: an absent `~/.yarnrc.yml` on that list stops every `yarn` command.

Create each listed path before you deploy. For shell files, a blank file isn't enough, since an empty `~/.bash_profile` or `~/.xinitrc` can break a login. Give those files real content.